An energy utility keeps its login service on the private network, alongside the asset-lookup server it wants staff to reach from claude.ai. The developer asks whether the usual way of adding the server will handle sign-in.

It depends on how the Claude Enterprise MCP tunnel treats that login service, the OAuth authorization server. When it is inside the network, or its source-IP allowlist blocks Anthropic, she finds her case before an Owner adds the custom connector. Two cases replace the standard connector steps:

- **The authorization server has no route on the tunnel.** A route is a named mapping to an internal URL. She follows the Set up OAuth sign-in procedure instead.
- **It has a route but no split metadata has been published.** She follows the procedure to set the Tunnel OAuth configuration instead.

With both a route and split metadata, the standard steps can apply after a check of `authorization_servers`.